**Pattern-based approach to enrollment**

The pattern-based approach is the fallback that the clinical-trial-protocol skill in Anthropic's life-sciences repository prescribes when its sample size script fails. Claude looks at similar trials found in the Step 1 research and uses their enrollment numbers. A prominent disclaimer is required, with the trials identified by NCT number: "Sample size calculation could not be performed. Enrollment target based on similar trials: [NCT numbers]. Requires biostatistician review and validation."